**Claude gift subscriptions are web-only to redeem**

Claude gift subscriptions can only be redeemed on the web. The Claude mobile app is not a place to redeem them. Anyone who gets an error while trying to redeem should make sure they are signed in to Claude on the web. From there, the gift email or link works, as does entering the gift code at claude.ai/gift/redeem.